**Q: What will I see when a privacy-legal policy-monitor sweep finishes? How is the report laid out?**

The policy-monitor skill in the privacy-legal plugin (anthropics/claude-for-legal) uses a template titled "Privacy Policy Monitor — Sweep Report". Below the title come the summary lines:

```markdown
**Date:** [date]
**Outputs scanned:** [N files] | **New since last sweep:** [N files]
**Gaps found:** [N] REQUIRED | [N] ADVISABLE
```

Four sections follow, in this order: REQUIRED updates, ADVISABLE updates, No action needed, and Next steps. REQUIRED gaps are those where the privacy policy is contradicted by practice or has no coverage of processing that is occurring. ADVISABLE gaps are those where the policy is silent but not in conflict.